How many model menus does a no-code automation builder need? Its customers pick a model for an agent that keeps replying while slow workflow steps run, and the product connects through three different platforms. The developer has started three separate lists by hand.

Two lists are enough for async tools in Claude Managed Agents, the beta feature behind that behavior. The Claude API and Claude Models on Google Cloud (Anthropic managed) share an identical set of 14 models: Claude Fable 5.2, 5.1, and 5; Claude Mythos 5.2, 5.1, and 5; Claude Opus 5.6, 5.5, 5, and 4.8; Claude Sonnet 5.6, 5.5, and 5; and Claude Haiku 5.5. Claude Platform on AWS has 11 models, which is the same set without Claude Mythos 5.2, Claude Mythos 5.1, and Claude Mythos 5. The developer can build the AWS menu by dropping those three from the longer list.